Ibrahim manages a bicycle shop and doesn't write plugins, but he has installed one in Claude Code to query his supplier's stock. He would like to know his side of keeping the login safe.

The MCP authentication reference in the plugin-dev toolkit (anthropics/claude-plugins-official) has a list for people who use plugins built on Model Context Protocol servers. Users should set environment variables before using the plugin, for example with `export API_TOKEN="your-token"`. They should keep tokens secure and private, rotate them regularly, and use different tokens for dev and prod.

Two more items complete the six. A `.env` file, which can hold these variables, should not be committed to git. When a plugin signs in through OAuth, the user should review the scopes before authorizing; the required scopes are shown during the consent flow.